**The Benchling integration in Claude: what it reaches and what it returns**

Benchling is an R&D platform in which scientists keep experiments, notebooks and structured records. The Benchling integration, also called the Benchling connector, links Claude to that data. It relies on Claude's ability to use remote connectors. Once connected, a scientist can ask Claude a question and receive a clear summary with links back to the source experiments, notebooks and structured records behind it.

A query that Claude sends to Benchling can search the full breadth of the customer's Benchling environment. Three kinds of data are covered:

- **Experimental results and study data.**
- **Notebook content**, such as text and attachments.
- **Structured records**, such as registry items, inventory and templates.

The integration draws these data types together into a single unified answer. A scientist whose question touches a notebook entry, a registry item and a study result does not have to open each one and piece the information together by hand across entries or projects.

Internal data is not the only possible input. A user can choose to pull in public literature sources too, which puts the organization's own Benchling knowledge and external knowledge in one place. Adding public literature is the user's choice.

The breadth of the search does not widen anyone's access. Every result follows the access permissions already set in Benchling, so each person sees only the data they are meant to see. A record that Benchling does not allow a researcher to view stays out of that researcher's results in Claude as well.